**Making an inventory of tools**

A systems administrator at a waste hauling company keeps a record of every integration and the tools that each one gives Claude. A supervisor has asked to connect the company's fleet account, so she needs the exact names.

The Samsara MCP plugin, listed in the Claude marketplace, provides five tools:

- `describe_query`
- `read_reference_card`
- `report_agent_experience`
- `run_query`
- `samsara_assistant`

The plugin's listing explains that Claude uses Samsara's tools to find the queries available for the user's account, run them against live data, and work through multi-step tasks like building a weekly report. It also says users can ask the Samsara Assistant a plain-language question and get a written answer. The administrator can enter these five names in her record, noting that access follows each user's Samsara role-based permissions.